**`auto_mode_gateway_check_retired`**

`auto_mode_gateway_check_retired` is the value of `error.details.error_code` in a `400` that the API returns where it has stopped accepting Claude Code's `fallback_check` requests from an organization. Those are classifier requests that Claude Code marks with `"fallback_check":1` in `metadata.user_id` when auto mode's server-side checks don't reach a session. An LLM gateway that rewrites errors has two obligations: keep the `400` status, and keep the string `auto_mode_gateway_check_retired` either in `error.details.error_code` or in the error message.